**Sorry, total beginner here. I saw that Claude 2 was "on Amazon Bedrock." Is Bedrock a model of its own?**

No, Bedrock is a service through which models are offered. Anthropic's August 2023 announcement of Claude 2 on Amazon Bedrock describes it as a fully managed service that makes leading foundation models accessible via an API (application programming interface). Its purpose, in that description, is to make it easier for businesses to build and scale applications based on generative AI. Claude 2 was one such foundation model: on August 23, 2023, Anthropic said that customers could now use it through Amazon Bedrock.